**A successful response doesn't name the payer**

Suppose a back end sends a Claude API request with `billing_policy` set to `{"type": "billing_policy", "bill_to": "user_profile"}` under Linked billing (beta), and the call succeeds. The reply is an ordinary message that doesn't identify who was charged. To find out whether the customer's organization paid, look at the bill in the Claude Console: the customer's Linked platforms page shows the app's spend, and your User profiles page leaves the request out of **Your spend**.